A build engineer runs scripts under Anthropic Sandbox Runtime (srt) on Linux with `allowAllUnixSockets` turned on. One script fails with `No space left on device`, yet the disk is half empty.

The error comes from the namespace limit. srt normally uses a seccomp helper, a system-call filter, to stop sandboxed commands from creating namespaces. When that helper is absent, because `allowAllUnixSockets` is set or no helper exists for the architecture, srt passes `--disable-userns` to bubblewrap, its Linux sandboxing tool. That flag refuses a new user namespace with `ENOSPC` and refuses nothing else.

The fallback has three conditions: bubblewrap 0.8.0 or later, not installed setuid, and `enableWeakerNestedSandbox` off. If any of them fails, nothing limits namespaces, and srt logs a warning once per process.